**Configuring a local server for user-level Zoom messaging**

To run a user-level Zoom messaging app during local development, the server needs the app's client ID and client secret, the address of its OAuth callback, and a port. The callback for local work is `http://YOUR_DEV_HOST:4000/auth/callback`, matching port 4000. The team-chat setup guide of the Zoom plugin for Claude puts these settings in the Team Chat API `.env` file:

```bash
ZOOM_CLIENT_ID=your_client_id_here
ZOOM_CLIENT_SECRET=your_client_secret_here
ZOOM_REDIRECT_URI=http://YOUR_DEV_HOST:4000/auth/callback

PORT=4000
```